# Design note: policy that belongs in the self-hosted runner image

**Scope.** This note covers Claude Code self-hosted environments (public beta, Team and Enterprise plans). A runner image can carry a user-level `~/.claude/settings.json` and a `managed-settings.json` at the standard system path. Three policies should live in the image because other locations don't deliver them reliably.

**1. Refusing to start without server-managed settings.** Setting `forceRemoteSettingsRefresh` only in the claude.ai admin console leaves a gap. The key would arrive with the server-managed settings, and a new session has no cached copy of those. After a failed fetch, that session runs without the settings until a later fetch works. The image's `managed-settings.json` therefore carries the key too:

```json
{
  "forceRemoteSettingsRefresh": true
}
```

Runners in an environment that an Owner routes Claude Tag channels to must omit it, or those channel sessions fail to start. When the key does stop a session, Claude Code's last output, visible in the session or the runner's log, includes `Your organization requires remote managed settings to load, but they could not be loaded.`

**2. Rules for Bedrock and Agent Platform sessions.** Sessions that send model requests to these providers make no fetch of server-managed settings, so the key has no bearing on whether they start. Their rules have to be enforced from the image's `managed-settings.json`.

**3. Auto mode as a default.** In auto mode, a classifier model reviews actions before they run. Claude Code honors a `defaultMode` of `auto` only from the image-wide or user-level settings file, which prevents a checked-out repository from granting itself that mode. Routine calls in auto mode, including `Bash` network requests, run without a human in the loop, so session containers need default-deny network egress and the rest of the deployment hardening first.